To route a request, the proxy in an Anthropic MCP tunnel strips the tunnel's domain from the incoming hostname and looks up the remaining subdomain. That domain comes from `tunnel_domain` in the proxy config, which must match exactly what the Claude Console shows on the tunnel detail page; after correcting it, the proxy has to be restarted. A missing or incorrect value produces `502 No route configured for host` for the caller and `no route for host` in the mcp-proxy log.